Given only a file ID, a Java application can fetch that file's content from the Claude API in one call. The result does not arrive as a parsed JSON object, because the Anthropic Java SDK treats it as a binary response, a category meant for API responses that aren't necessarily JSON. The method is `client.files().download(...)`, and the type to declare is `com.anthropic.core.http.HttpResponse`.

```java
String fileId = "file_abc123";

com.anthropic.core.http.HttpResponse response = client.files().download(fileId);
```